**Request review: a draft for Claude Tag**

A colleague planned to send Claude Tag, which takes tasks as `@Claude` in workspace channels, the following top-level message:

```
@Claude Plan the move of our team docs to the new wiki. Also look into
why signups feel slow. I'll edit this later with the links.
```

**Comment 1: split the tasks.** The draft holds two unrelated jobs. Each top-level message starts a new task for Claude, and separate tasks belong in different threads. Send two messages. The split does not separate Claude's channel notes, which apply to every thread in the channel.

**Comment 2: do not rely on an edit.** Claude will not pick up links added that way, because editing a sent message has no effect. Include them now or send them as a new reply in the thread.

**Comment 3: name the inputs.** Claude is able to read the channel, search the workspace, and draw on that channel's connections and attached files. Say which of these matter. If a good example exists, link it, paste it, or tell Claude where to find it.

**Comment 4: match the request to the work.** The docs move is big and complex, so ask for an outline of the plan and agree on it before Claude starts. The signups question is ambiguous, so say that, explain why it matters, and let Claude suggest a few directions first.

The revised messages:

```
@Claude We're moving the team docs to the new wiki. Use the attached
page list. Propose an outline of your plan before you start.
```

```
@Claude This one is exploratory: why do signups feel slow? It affects
next month's priorities. Search the workspace and propose a few
directions before we decide how to proceed.
```